**Tool count of the NetSuite listing in the Claude marketplace**

The NetSuite listing in the Claude marketplace, which connects Claude to NetSuite data, names 17 tools, and every name begins with the prefix `ns_`. The full list is:

```
ns_createRecord
ns_getRecord
ns_getRecordTypeMetadata
ns_updateRecord
ns_getSubsidiaries
ns_listAllReports
ns_runReport
ns_listSavedSearches
ns_runSavedSearch
ns_runCustomSuiteQL
ns_getAccountingBooks
ns_getAccountingContexts
ns_getNexusIds
ns_getSuiteQLMetadata
ns_selector_app
ns_report_filters_app
ns_prompt_library_app
```

Fourteen of the names use camel case after the prefix, and the last three use underscores and end in `_app`.